When Claude is fixing a bug during a coding session, it can have the actual errors and stack traces from production available to it. Bringing that production context into the session is one of the uses named for the connector offered by Sazabi, the observability and security platform listed in the Claude marketplace, where it is described as letting Claude work directly with production data.